Three services make up a newsroom's publishing pipeline: a headline suggester, a caption writer and a nightly archive tagger. Each keeps its own configuration file. After a new workspace is set up, the developer updates the headline suggester for testing and assumes the other two will be covered automatically.

Enterprise Frontier Safeguards (EFS, in beta) on Claude Models on Google Cloud (Anthropic managed) is turned on per workspace, and it applies to every request to every model in that workspace. The new workspace's ID therefore belongs in the test requests and in every later request that EFS should cover.

For the newsroom, the test calls carry the new ID right away and contain no sensitive data. Real traffic stays on the existing workspaces until the setup check is done. After that, each service that EFS should cover gets the new workspace's ID in its configuration.